A research computing administrator is preparing a Linux machine for a team that will forecast clinical trial outcomes. He needs to know which Python packages to provide and whether the tool fetches them itself.

The clinical-trial-forecast skill, published in Anthropic's anthropics/life-sciences repository and run in Claude Science, installs nothing. Its own scripts use only the Python 3 standard library, so they need no extra packages. The exception is the model step, phase 4 of the workflow, which builds a Monte Carlo simulation that a critic reviews. That step needs three packages: numpy, scipy and pandas. Since the skill will not install them, the administrator makes sure that Python 3 and all three packages are available before the team starts a run. The README lists "Python 3 with numpy, scipy and pandas" among the things a user needs.